**Q: The Compliance API shows the Claude Desktop auto-update setting changed to `true`. So the app is updating itself now, right?**

It's the opposite. The update type is `claude_desktop_auto_updates_disabled`, and its value is inverted relative to the "Auto-updates" setting, which decides whether Claude Desktop downloads and installs new versions on its own. True means "Auto-updates" is off. False or null means it is on.

```json
{
  "type": "claude_desktop_auto_updates_disabled",
  "previous_value": null,
  "current_value": true
}
```

In a `ClaudeOrganizationSettingsUpdated` activity from `GET /v1/compliance/activities`, this entry says that "Auto-updates" was on for the organization before the change and is off after it. The same reading applies to both `previous_value` and `current_value`.